An on-call engineer, Fergus, is paged because a job that checks for new versions of Anthropic's list logged an HTTP 503. The log recorded only the status number, so he cannot tell one cause from another.

The job calls the Claude API's List Eligibility Lists endpoint, `GET /v1/user_profiles/eligibility_lists`, a beta endpoint for platforms Anthropic has approved. This endpoint has its own error code, `authorization_check_unavailable`, which arrives with HTTP status 503. The code sits in the response body at `error.details.error_code`, the part his logger discarded.

Fergus updates the job to record `error.details.error_code` alongside the status. He keeps his generic error handling in place too, because this method, like any method of the Claude API, can also return the general HTTP errors.